A rate limit that makes a scheduled run fail does not pause a Claude Managed Agents deployment, because it counts as a recoverable failure. An archived or missing environment is different, and so is an archived subagent. Those errors are non-recoverable, and a scheduled run that fails with one pauses the deployment automatically. The webhook for that automatic pause is the same one sent when a deployment is paused by request: `deployment.paused`. A handler should therefore not assume that a person caused it.